For a vendor review, an IT administrator has to fill in a field asking who holds final say over an open standard her company relies on, the Model Context Protocol (MCP). She knows about a group that votes on direction, but not whether anyone stands above it.

In SEP-932, the Specification Enhancement Proposal created on 2025-07-08 that established MCP governance, the top level of the hierarchy is the Lead Maintainers. The proposal gave them three powers. They can veto any decision. They appoint and remove Core Maintainers, the group responsible for protocol evolution and project direction. They have admin access to all infrastructure.

That reach is wider than the Core Maintainers' veto, which covers Maintainer decisions and takes a majority vote. The administrator should date her entry, because SEP-932 is Final and does not reflect changes made afterward.